A release engineer named Tomás is reviewing a pull request for a furniture retailer's shopping agent. It rewords one tool description and touches no agent code, and he wonders whether it can go in untested. Under the run pattern of the commerce-evals skill, part of the commerce-builder plugin in anthropics/commerce-agents, it cannot. Every merge to the agent, a skill, a tool description, or a fixture runs the regression set, so a description edit counts just as an agent change does.

The skill also says how that run is judged. Each case in the regression set is run over several trials, not once, and a pass threshold per set decides the result. The skill gives no number for the trials or the threshold. Tomás therefore triggers the regression set on this merge and checks the outcome against the threshold his team uses for that set.